Lena likes getting a phone alert from Claude Code when she has stepped away, but the buzzing is pointless while she sits at her keyboard watching the same session. Her workaround has been silencing the phone and then forgetting to turn it back on.

Claude Code 2.1.181 (June 17, 2026) added an environment variable for this: `CLAUDE_CLIENT_PRESENCE_FILE`. She points it at a marker file, and Claude Code uses it to suppress mobile push notifications while she is at the machine. She sets it in her shell, using a path of her own choosing:

```
export CLAUDE_CLIENT_PRESENCE_FILE=/path/to/marker-file
```

The variable targets mobile push notifications during the time she is present at the computer. It requires Claude Code 2.1.181 or later, which `claude --version` confirms.